During an AWS tidy-up at a real-estate listings company, someone removed IAM roles that looked unused. They were the roles that gave Anthropic access to an Amazon S3 bucket. The bucket was set up with CloudFormation, so the developer's instinct is to delete the stack and redeploy it, or to launch a fresh one beside it.

For customer-owned storage under Enterprise Frontier Safeguards (EFS), a beta on Claude Platform, the roles have to be restored exactly as they were, and CloudFormation setups have a strict rule. Don't delete the stack, don't update it, and don't create a second stack for this bucket. The fix is to contact the Anthropic account team at once. Requests keep working for a grace period of up to 24 hours while writes fail, and might be refused afterwards.